**The `BetaClaudeTagBundleRepositories` object**

`BetaClaudeTagBundleRepositories` is the object that the Claude API's beta Get Bundle Repositories endpoint returns. It describes the GitHub repositories that a Claude Tag Bundle grants Claude write access or read-only access to, and it has four fields:

- `type`: always `"bundle_repositories"`
- `bundle_id`: a string
- `repositories`: an array of strings, for repositories with write access
- `read_only_repositories`: an array of strings, for repositories with read-only access